The developer of an assistant for interior designers has three complaints in the backlog. The assistant forgets a renovation's details between sessions, it repeats suggestions that a designer already rejected, and it never accumulates what it learns about suppliers.

Each complaint matches a use case of the memory tool on Claude Platform, which lets Claude keep files that persist across conversations:

- Project context is maintained over multiple agent sessions, which covers the renovation details.
- Lessons from earlier interactions, decisions and feedback are applied to new tasks, which covers the rejected suggestions.
- A knowledge base is built up over time, which covers the supplier notes.

One configuration serves all three. The request adds `{"type": "memory_20250818", "name": "memory"}` to `tools`, and the application runs the file operations that Claude requests under `/memories`. Any Claude 4 or later model can use it.